**Q: I'm new to handling vendor paperwork, and a colleague mentioned that Anthropic has a "DPA". What does that stand for, and how do I get to it?**

DPA stands for Data Processing Addendum. Anthropic has one that commercial customers can both view and sign. The instructions are in the Anthropic Privacy Center at privacy.claude.com, in an article titled "How do I view and sign your Data Processing Addendum (DPA)?" Look for it in the Commercial Customers collection, which is the group of articles written for customers of the API, the Console, and the Team and Enterprise plans.